Priya leads a mobile team and has become the person colleagues turn to with Claude Code questions. She would like help preparing sessions and materials, without handing over the decisions about what her team adopts.

The Champion Kit plugin for Claude Code, named `champion-kit`, provides commands and routines for Claude Code champions. Claude does the prep work on her real repository, and Priya stays in charge of what gets used. She can run one of its commands, or ask in her own words and let Claude pick the right one.

The plugin builds on the public Claude Code champion kit. On top of that, it adds its own steps of AI adoption and its own plays. Those additions aren't part of the Claude Code docs, so Priya won't find them by searching there.